**Q: Experienced bar tutor here, looking at the `study-plan` skill in Anthropic's claude-for-legal Law Student plugin. I gather it deprioritizes a student's strong subjects without dropping them. Accurate? And where does the subject list come from?**

Accurate. The strongest subjects get the least priority and are "Still reviewed, not drilled heavily," while the weakest get the most priority and more sessions. As for the list itself, a bar plan takes its subjects from the NCBE subject outline for the student's exam format, whether NextGen, traditional UBE or state-specific. A plan for a law school class takes them from the syllabus. Either way, the skill has Claude confirm the list with the student by asking "any subject I should add or drop?"